**Q: We built a lab tool and got asked "How much did we learn about biology?" My read is that they're applying basic science criteria to a technology project. Fair?**

That reading is correct according to the scientific-problem-selection skill in Anthropic's bio-research plugin. Its Optimization Function Selection reference describes this exact scenario as evaluating technology with basic science metrics. A technology project is instead scored on how widely it will be used and how critical it is for the application. The recommended fix is to frame the work explicitly as technology development and lead with a statement in this form: "This enables experiments that are currently impossible, which [X] labs need for [Y] applications." Here X stands for the labs that need the tool and Y for the applications.